A freelance developer is assembling a prompt for a yoga studio's app, which uses Claude on Claude Platform to draft answers to students' emails. He has three pieces on his screen: the studio's style instructions, four past emails with the owner's answers, and a slot for the incoming email. He isn't sure what order they go in.

The four email-and-answer pairs are prompt examples, samples that show Claude the format and tone wanted. A good place for them is between the instructions and the new message that Claude should answer:

```text
Write two or three short sentences of plain text, signed Lena.
Match Lena's voice and length.

<examples>
...
</examples>

Write the reply to this email:

{email}
```

The dots stand for the four pairs, each in its own `<example>` tags. The app replaces `{email}` with the student's message.